For ledger work in a client's Xero books, the tools `create-account`, `create-bank-transaction`, `create-manual-journal` and `delete-manual-journal` handle accounts, bank transactions and manual journals. Fixed assets have `create-fixed-asset` and `create-fixed-asset-type`, while tracking has `create-tracking-category` and `create-tracking-options`. The plugin that lists these ledger and asset tools in the Claude marketplace is Meridian Connector for Xero.